**Four companion gems: reading the Anthropic Ruby SDK's platform support from the dependency side**

The Anthropic Ruby SDK, installed as the `anthropic` gem, reaches Claude on several cloud platforms through dedicated client classes. Most of those classes need one more gem, so the platforms can be learned by starting from that extra dependency.

**`googleauth`** serves two classes that belong to different offerings. `Anthropic::VertexClient` connects to Claude Models on Google Cloud (Google managed). `Anthropic::GoogleCloudClient`, which is in beta and ships in the main `anthropic` gem, connects to Claude Models on Google Cloud (Anthropic managed). The beta class takes its workspace ID from `workspace_id:` in the constructor or from the `ANTHROPIC_GOOGLE_CLOUD_WORKSPACE_ID` environment variable.

**`aws-sdk-core`** is also shared by two classes. `Anthropic::BedrockMantleClient` is the one for Amazon Bedrock's `bedrock-mantle` endpoint. `Anthropic::AWSClient`, part of the main `anthropic` gem, is the one for Claude Platform on AWS, which is available in beta. It finds its workspace through a `workspace_id:` constructor argument or through `ANTHROPIC_AWS_WORKSPACE_ID`.

**`aws-sdk-bedrockruntime`** pairs with `Anthropic::BedrockClient`, the class for the `InvokeModel` API on Amazon Bedrock's `bedrock-runtime` endpoint.

**`anthropic`** itself provides `Anthropic::FoundryClient` for Microsoft Foundry. Its constructor accepts `resource:` together with `api_key:`, or with `azure_ad_token_provider:` when Microsoft Entra ID is used. Setting `ANTHROPIC_FOUNDRY_RESOURCE` and `ANTHROPIC_FOUNDRY_API_KEY` in the environment is the other route.

Because `googleauth` and `aws-sdk-core` each support two classes, seeing either one in a `Gemfile` does not reveal which offering the application calls. The class name in the code does.